The single-agent-loop-kit from Anthropic sets a test in its audit step for whether a subagent has earned its own context. One of three things has to be true, with the number or line that shows it written down. First, the subagent reads far more than the main agent needs afterwards. Second, it does parallel or independent work: several fresh contexts explore separately, or one checks another's work without seeing how it was produced. Third, there is tool overload or conflict that skills cannot fix, meaning the main agent measurably picks the wrong tools with everything loaded, or the instructions truly contradict each other.